**Using `ant beta:sessions connect` in a shell script**

*I assumed I could run `ant beta:sessions connect` from an unattended script to follow a Claude Managed Agents session and feed it messages. Is that the right tool?*

It isn't. Unless you add `--web`, which opens the session viewer in a browser, `ant beta:sessions connect` (ant CLI 1.32.0 or later) requires an interactive terminal.

For scripts, use these two ant CLI commands in its place:

- `ant beta:sessions:events stream`
- `ant beta:sessions:events send`

Keep `connect` for the times when you are at a terminal yourself and want to follow or steer the session by hand, and build your automation on the `stream` and `send` commands.